**I've got a few habits I want Claude Code to respect in everything I work on, plus conventions my whole team should share. Do these all go in the same CLAUDE.md?**

They go in two different files. Put your own habits in the user CLAUDE.md, which holds personal preferences and follows you across every project on your machine. Put the team conventions in the project CLAUDE.md, which is checked into the repo and shared with your team.

A rule such as "Put new API routes in src/api/handlers, one per file" describes one codebase that everyone works in, so it suits the project file. A preference that is yours alone and applies everywhere suits the user file. You don't need to choose between them, since Claude loads both at launch and they stack.